**Choosing the region for a batch request's inference**

In the Claude API's beta Message Batches endpoint, a request that names no geographic region has its inference processed according to the workspace's `default_inference_geo`. To pick the region for an individual request instead of relying on that workspace default, set the optional `inference_geo` string parameter inside that request's `params` object.